Three emails went out from a bike shop last month through Poptin, and the owner cannot tell why only one of them brought customers in. He wants the results side by side, down to which links people chose and when they engaged.

The skill for this is `analyze-poptin-campaign-performance`, one of 14 skills in the Email Campaigns - Automations.app plugin on the Claude marketplace. It compares campaigns on five kinds of metric: opens, clicks, delivery, bounce and opt-out. The comparison also includes link breakdowns and engagement timing.

Those measures map onto the owner's questions. Delivery and bounce figures concern whether the messages arrived, opens and clicks concern what readers did, and opt-outs concern who left. The link breakdown and the timing add detail about where and when people engaged. The plugin is instruction-only, so his Poptin account needs its own separate connection.